Workspace scope decides where an MCP tunnel can be archived. On Claude Platform, a new tunnel (a route to MCP servers in a private network) is assigned to whichever workspace the Claude Console had selected at creation time. Archiving therefore begins by choosing that same workspace in the sidebar workspace picker on the MCP tunnels page. Only then do you open the tunnel's row menu and select **Archive**, which is permanent. MCP tunnels are a research preview that requires requesting access.